The presentation designer at a small advisory firm is asked which text colors the filled-in slides should use, and whether the firm's navy may appear anywhere.

For body content, the pitch-deck skill in the Pitch Agent plugin of Anthropic's financial-services repository directs Claude to apply production formatting, the look of a finished slide rather than a template's instruction boxes. That typically means dark text, `#000000` or `#333333`, on a white or light background. Headers and accent areas may use brand colors, so the navy can appear there.

The skill also supplies a recognition test. Light or white text on a bright colored background in a body area shows that placeholder formatting was inherited from the template. The test excludes headers, where brand colors are permitted. A body paragraph in white on orange fails it and should be reset to dark text on a light background.